Testing his ticket lookup, Olu noticed that a badly typed argument got through validation. His tool accepts either an identifier or a name, and he had placed each field's type inside its own `oneOf` alternative. The Model Context Protocol (MCP) 2026-07-28 schema warns about this layout for a `Tool`'s `inputSchema`, the JSON Schema of its parameters. A subschema that fails because of a type error cannot be told apart from one that simply does not apply. Type constraints inside `oneOf` branches are therefore not enforced for whichever branch does not match. When using composition keywords, Olu should declare `properties` at the schema root and keep the branches to presence assertions such as `required`:

```json
{
  "type": "object",
  "properties": {
    "id": { "type": "string" },
    "name": { "type": "string" }
  },
  "oneOf": [{ "required": ["id"] }, { "required": ["name"] }]
}
```